A missing `hook_started` event for a `PreCompact`, `PostCompact`, `SessionEnd` or `Notification` hook is expected in Claude Code's stream output, because hook events like these never produce one. Two other signals remain for them. `hook_progress` appears while a command hook is producing output and has run for more than a second, and `hook_response` appears only at the finish of a hook that runs in the background. These limits hold even when the run uses `--include-hook-events`, the CLI flag that includes hook lifecycle events and requires `--output-format stream-json`:

```bash
claude -p --output-format stream-json --verbose --include-hook-events "query"
```